**Q: Members of our org can ask for a higher spend limit. Is there a way to pull those asks through the Claude API?**

Yes. The Claude API has a List Spend Limit Increase Requests endpoint, which belongs to the beta organization part of the API reference. It is a GET call on `/v1/organizations/spend_limit_increase_requests`, and it lists the organization's spend limit increase requests with the most recent first.

```bash
curl https://api.anthropic.com/v1/organizations/spend_limit_increase_requests \
    -H 'anthropic-version: 2026-10-21' \
    -H "Authorization: Bearer $ANTHROPIC_API_KEY"
```

Because of that ordering, the first item in the returned `data` array is the newest request, so a script that wants the latest asks reads from the top of the list.